A bike-rental startup wants an agent that files maintenance tickets in Linear and checks stock in the company's own booking app. The developer plans to write glue code for both. Claude Managed Agents treats the two needs differently.

Third-party services such as GitHub, Linear or Slack are connected through MCP servers. Each server implies a credential: a Linear MCP server needs a Linear API token, for example. The token is worth noting while designing the agent, and it is collected at session setup.

The stock check is the case for a custom tool, because the startup's own app must answer the call. A custom tool is defined by a name, a description and an input schema, and the developer supplies the handler code that responds. The result is one MCP server for Linear and one custom tool for bike availability.